Graduate student Wei keeps a list of article links and a home-made downloader that copies each page's text into a request to the Claude Messages API. The downloader is one more thing to maintain, and Wei would like the model to retrieve pages by URL.

The web fetch tool covers that need. It is declared in the `tools` array with `type: "web_fetch_20250910"` and `name: "web_fetch"`:

```json
[{"type": "web_fetch_20250910", "name": "web_fetch"}]
```

The model calls the tool by the name `web_fetch`, and the same name appears in `tool_use` blocks. The remaining fields of this version are all optional: `allowed_callers`, `allowed_domains`, `blocked_domains`, `cache_control`, `citations`, `defer_loading`, `max_content_tokens`, `max_uses`, `strict` and `url_sources`. Wei should note that citations for fetched documents are disabled by default.